Submitting a URL or a sitemap, blocking a URL or unblocking it, and adding or verifying a site are all changes that a Claude user can make in Bing Webmaster Tools through a marketplace plugin. The plugin's listing says that each such change is held until the user approves it. It credits these actions to Markifact's Bing Webmaster Tools MCP, which is offered in the Claude marketplace under the plugin name Bing Webmaster Tools by Markifact.